Code execution, the Claude API tool that works inside a container, is billed in one of two ways depending on the other tools in the request. Alongside `web_search_20260209` (or later) or `web_fetch_20260209` (or later), its calls add no charge beyond the standard input and output token costs. In a request that has neither of those tools, Anthropic bills it by execution time, and that time is tracked separately from token usage.